Bringing faculty along was a distinct task in Syracuse University's deployment of Claude. Jeff Rubin, the Chief Digital Officer, argued that attention to students can crowd out teachers: "we've got to educate the educators." According to Anthropic's case study, Syracuse answered with voluntary AI workshops, each session regularly attracting between 200 and 500 people. It also gave faculty and staff open forums for raising concerns from academic integrity to mental health, which it named Communities of Practice.